`/automation-audit` is a slash command (a command whose name begins with a slash) in the ActiveCampaign plugin for Claude. It reviews active automations and surfaces the ones worth attention. As the plugin's marketplace listing describes it, the review covers entered/completed counts, likely drop-off, stale workflows and recommendations.